# Design note: wrapping Delete Service Account Workspace Member in an internal tool

This note describes the inputs and outcome handling for a tool that removes service accounts from workspaces through the Claude API's Delete Service Account Workspace Member endpoint. The tool authenticates with an `org:admin`-scoped OAuth access token, since the endpoint refuses Admin API keys.

## Inputs

The wrapper takes two strings, and both go into the URL path `/v1/organizations/workspaces/{workspace_id}/service_accounts/{service_account_id}`, sent with the DELETE method.

- `workspace_id` identifies the workspace.
- `service_account_id` identifies the service account.

The endpoint also accepts an `anthropic-version` header, which is an optional string. The tool sends `2026-10-21`.

## Outcomes

On **200**, the tool logs the returned object. Its `type` is `service_account_workspace_member_deleted`, and it includes the `svac_...` service account ID and the `wrkspc_...` workspace ID from the request. The log line says "request accepted" and not "removed", because a service account keeps its implicit membership in the default workspace even after a 200.

On **400**, the tool suggests that the operator check whether the workspace is archived. Archived workspaces answer this call with 400, so a batch job that walks through many workspaces should expect that status for them.

On **403**, the tool parses the JSON body and reports the value at `error.details.error_code`. The endpoint-specific code for this status is `sandbox_egress_restricted`.

For **anything else**, the tool shows the status and the body unchanged. Every method in the Claude API can return the general HTTP errors, so the handler keeps a fallback branch beyond the three statuses above.